**`completed` result with empty `content` (Claude API async tools)**

A `completed` result closes an async tool call, and the Claude API accepts one that has no `content`. Leaving it empty has a drawback: Claude might call its `wait` tool in expectation of more output. When an earlier running result already delivered the job's last output, the closing result should still say something brief, for example:

```text
Job 12 has finished.
```